**We don't run `helm upgrade` against the cluster; we apply plain manifests. How do we get a values change into our Claude Enterprise MCP tunnel?**

Render the chart to a manifest file and apply that. First edit `values.yaml`. From the directory that holds the file, render the chart with the version and digest that you verified:

```bash
helm template mcp-tunnel \
  oci://us-docker.pkg.dev/anthropic-public-registry/charts/tunnel:<chart-version>@<chart-digest> \
  -n mcp-tunnel \
  -f values.yaml > rendered.yaml
```

Then deploy the output:

```bash
kubectl apply -f rendered.yaml
```

Kustomize is also an option for deploying the rendered output. Afterward, watch the rollout with `kubectl -n mcp-tunnel rollout status deployment/mcp-tunnel`. An install with another install name uses it in place of `mcp-tunnel`.